A failover plan is being drafted for a phishing-email analyzer at a verified organization. The architect wants two independent places to send Claude Mythos 5.2 traffic and has pencilled in Claude Platform on AWS as the backup, with the older Claude Mythos 5.1 as a last resort there.

Neither AWS idea has support. The docs don't list Claude Mythos 5.2 for Claude Platform on AWS, and Claude Mythos 5.1 is not offered on it.

Two platforms are confirmed for `claude-mythos-5-2`: the Claude API and Claude Models on Google Cloud (Anthropic managed). The plan can make one the primary and the other the backup. If the architect wants a third platform, availability there should be confirmed on the Claude Mythos 5.2 docs page before it goes into the design.